**Q: When the initiating-coverage skill builds the final report, does it condense the earlier research and pick out the best charts?**

No, the instructions ask for everything. In Task 5 (Report Assembly) of the initiating-coverage skill from Anthropic's anthropics/financial-services repository, Claude is told to copy the full Company 101 sections, 6-8K words from the Task 1 company research, verbatim. It must insert all 25-35 charts from Task 4 and extract every financial table from Task 2 (the financial model) and Task 3 (the valuation). Two sections get word targets as well. Projection assumptions should run 2,000-3,000 words with product-by-product detail, and the scenario discussion should run 1,500-2,000 words with specific Bull/Base/Bear parameters.